A screenwriting assistant on Claude Opus 4.5 holds long conversations about a script and caches the message history. Its developer added a heuristic that gives small questions a small reasoning allowance and rewrites a large one. Since then, the cached messages miss whenever the allowance switches.

The heuristic is responsible. It alters `budget_tokens`, the thinking budget of extended thinking (`thinking.type: "enabled"`), a deprecated Messages API setting for earlier models. A budget that changes from one request to the next causes cached messages to miss.

The fix is to choose a single budget when the conversation starts and send that value on every request in it. A figure big enough for rewrites doesn't have to be spent in full on small questions, because the budget is a target that the model can stop well short of.